A user in an organization has a built-in role and may additionally hold custom RBAC (role-based access control) roles, and the two are separate things. When the Claude Compliance API lists an organization's members through the List organization users endpoint, the role reported for each person is the built-in one, for example `owner` or `user`. It is returned in the `organization_role` field, which should not be read as a custom RBAC role.